**A prototype panel for session cost and plan limits**

During a hack week, Felix wants a small panel that shows what an agent session has cost and how it stands against plan limits. His app uses the Claude Agent SDK for TypeScript, and so far he has assembled the numbers himself from several messages.

Version 0.3.169 added an experimental method on `Query` that returns structured session cost, plan rate-limit and local usage-behaviors data:

```ts
// q is the session's Query object
const usage = await q.usage_EXPERIMENTAL_MAY_CHANGE_DO_NOT_RELY_ON_THIS_API_YET();
```

The name carries the warning: the method is experimental, it may change, and it should not be relied on yet. That suits a hack-week prototype, but not a feature that has to keep working across SDK upgrades. Felix keeps the call in one wrapper function, so a later change touches only that function.